When an RBAC Role grants more permissions than fit on one page, the Claude API hands them out across several requests. Each response from `GET /v1/organizations/rbac_roles/{rbac_role_id}/permissions` puts that page's `BetaRBACRolePermission` objects in `data` and reports further results through the boolean `has_more`. A response with more to fetch includes fields like these:

```json
{
  "has_more": true,
  "next_page": "eyJjdXJzb3IiOiAicmJhY19yb2xlXzAxIn0"
}
```

Sending that opaque `next_page` cursor, which can also be null, back in the `page` query parameter fetches the following page. This is the cursor pagination of List RBAC Role Permissions, a beta endpoint for Claude Enterprise organizations only.